**Q: We set up our Launch Radar risk calibration a while back, and the business has changed since. When does it need updating?**

It needs updating whenever the business gains something that the calibration doesn't yet cover. Launch Radar, the launch triage template in anthropics/claude-for-legal, classifies risk using the calibration in your plugin configuration, which is the product counsel's guide for sorting launches. Its README warns: "If your calibration is stale, so is the triage." Four kinds of change are named: new product lines, new regulators, new geographies and new third-party dependencies. Each has to land in the calibration before the radar can route launches on it.